**A plugin file contains only a path**

When a plugin from an HTTPS-hosted marketplace unpacks with a text file holding only another file's path, a symbolic link in the zip archive explains it: Claude Desktop versions before 20.10192.0 handle links that way. From 20.10192.0 on, the app substitutes a copy of the linked file, but only if that file is in the same archive. Administrators of Claude Desktop on 3P should pack the files themselves rather than symbolic links.